**Shape and position of `mcp_tool_listing`**

Each `mcp_tool_listing` block corresponds to one Model Context Protocol (MCP) server that the API asked for its tools while producing a Messages API response. These blocks come at the start of the response, under the MCP connector beta headers `mcp-client-2026-09-15` and `mcp-client-2026-11-21`. A block has `mcp_server_name` and a `tools` array, whose entries hold `name`, `description` and `input_schema`.

```json
{
  "type": "mcp_tool_listing",
  "mcp_server_name": "example-mcp",
  "tools": [
    {
      "name": "echo",
      "description": "Returns the text it receives.",
      "input_schema": {
        "type": "object",
        "properties": { "text": { "type": "string" } },
        "required": ["text"]
      }
    }
  ]
}
```